`claude-haiku-4-5-20251001` is the form that the ID `claude-haiku-4-5@20251001` takes after a migration from Claude Models on Google Cloud (Google managed) to Claude Models on Google Cloud (Anthropic managed). The `@` that precedes the snapshot date is replaced with a hyphen. This edit applies to the IDs of models earlier than Claude 4.6, so check which models your code uses.